**Letter to a new teammate: our Go scheduler and PHP storefront**

Welcome. Two services you'll touch let `claude-opus-5-6` start jobs that run for minutes: the Go scheduler runs database backfills, and the PHP storefront rebuilds the product catalog. Both rely on async tools, a Claude Messages API feature. When the model calls a slow tool, we reply immediately with a `tool_result` whose `status` is running and send the real result later. We also declare the wait tool, which the model calls when it has nothing left to do until a result comes in.

In Go, look for these pieces:

```go
client := anthropic.NewClient(option.WithMaxRetries(10))

// one entry in tools
{OfWaitTool20261101: &anthropic.WaitTool20261101Param{MaxWaitSeconds: anthropic.Int(600)}}
```

The entry selects the `OfWaitTool20261101` variant and points at a `WaitTool20261101Param`, with the number wrapped in `anthropic.Int`. An unfinished backfill is reported by an `anthropic.ToolResultBlockParam` with `Status: anthropic.ToolResultBlockParamStatusRunning`.

The PHP side reads like this:

```php
use Anthropic\Messages\WaitTool20261101;
use Anthropic\Messages\ToolResultBlockParam\Status;

$client = new Client(requestOptions: ['maxRetries' => 10]);
$wait = WaitTool20261101::with(maxWaitSeconds: 600);
```

Retries sit inside `requestOptions` there. An unfinished rebuild is marked by giving `ToolResultBlockParam::with(...)` the named argument `status: Status::RUNNING`.

We set 10 retries in both clients so that a brief API overload doesn't end a loop while a job is running.

One warning for your first change: never put `is_error` on a block that already has `status`, since the API allows only one of them per `tool_result`. If you find a helper that sets `is_error`, write the block out yourself.